On a morning when the company git server hangs, translators at a localization agency wait about two minutes for their first message, then work normally. Their administrator, Yusuf, later finds that the check that blocks certain tool calls never ran.

That check is a plugin hook, installed through Claude Code managed settings for Claude Desktop on 3P; hooks run at set points in a session. If Claude Code can't clone the plugin's marketplace, the session continues without the plugin and its hooks, and nothing in the conversation says so. A git server that never answers delays the first message by about two minutes, or less if `CLAUDE_CODE_SYNC_PLUGIN_INSTALL_TIMEOUT_MS` is set.

A hook that has to run even when the clone fails, or that users must not be able to change, belongs under the managed settings' own `hooks` key. Yusuf moves it there and puts its script on each device, where users can't change it.